After the network team at an insurance company replaced the certificate on the internal LLM gateway, a claims manager found that sessions in the Claude tab of Claude Desktop on third-party (3P) no longer worked. Each attempt failed with:

```
SSL certificate verification failed (UNABLE_TO_VERIFY_LEAF_SIGNATURE)
```

The message means Claude Code couldn't find the certificate authority (CA) that issued the gateway's certificate. Two different situations can produce it, so the team has to consider both. The gateway may not be sending its intermediate certificate, or the certificate may come from a private CA that the manager's device doesn't trust.

To check the first possibility, the team looks at which certificates the gateway sends. If the intermediate is missing, the gateway or the load balancer in front of it must be configured to send its full certificate chain. A private CA is handled through the setup for TLS-intercepting proxies.